Tomás, an IT administrator at a logistics company, has been asked to let the team's AI agent work with the issue tracker and the monitoring system. He needs to know which commands to run and in what order.

For Claude Tag, these connections come from the GitHub repository anthropics/claude-tag-plugins, which holds one plugin per service. Setup has two steps. Tomás first adds the repository as a marketplace, and then he installs each service the team uses:

```bash
# Add the marketplace first
claude plugin marketplace add anthropics/claude-tag-plugins

# Install the services you use
claude plugin install jira@claude-tag-plugins
claude plugin install datadog@claude-tag-plugins
```

Each install command names the plugin, then `@`, then `claude-tag-plugins`. Once the jira and datadog plugins are installed, their skills activate automatically when relevant, so his colleagues do not have to switch them on for each request.